**`Anthropic::Client` and redirects in Ruby**

`Anthropic::Client`, the client of the Anthropic Ruby SDK, sends its API key as `Authorization: Bearer <key>` in the release for Claude API version `2026-10-21`. The SDK drops `Authorization` whenever it follows a redirect to another origin, so the API key is now dropped at that point as well. A different origin doesn't require a different host: a redirect from `http` to `https` on the same host counts.